# Comparison: two custom role settings that affect skill and plugin scanning

On Claude Enterprise plans, skill and plugin scanning has Claude examine each uploaded or edited third-party skill or plugin for signs of malicious behavior. The outcome is always one of pass, warn, or fail. Admins who build custom roles meet two related settings that do different jobs.

## The Skill and plugin security scanning capability

This setting concerns who scanning applies to. Switching scanning on in organization settings covers the entire organization, and custom roles let you define its reach further. Turn the capability on, when creating or editing a custom role, for roles that should have access to skill scanning.

## The Libraries permission set to "Can manage"

This setting concerns who can override a result. A fail means malicious content was detected: the item is blocked, its banner gives the specific reason, and it stays unusable until someone with the right permission allows it. Owners and Primary Owners have that ability, as does a role with **Libraries** at "Can manage." An uploader who is none of these cannot lift the block.

Those who qualify can select "Allow anyway" on a blocked or warned skill or plugin, where the option is shown, in **Organization settings > Plugins & skills** or the Customize tab. "Revoke" reverses the choice later. Allowing a version clears the banner for everyone with access to it, so do it only after reviewing the item and only when you trust its origin.

| Goal | Setting |
|---|---|
| Define who scanning applies to | Skill and plugin security scanning capability |
| Let a role allow flagged items | Libraries permission, "Can manage" |